The SketchUp connector for Claude works from a description. A user tells Claude what they want to build, and Claude generates 3D models in response. The Trimble SketchUp listing in the Claude marketplace gives three examples of things a user might describe: a room addition, a piece of furniture and a site concept. The user can open, refine and share the models that Claude generates.